To let Claude use tools across several turns without managed infrastructure, Python code must request a response, record it as an assistant message, and either stop or return tool output. Output goes back in a user message whose `tool_use_id` equals the ID of the requesting block.

```python
while True:
    response = client.messages.create(
        model="claude-opus-5-6", max_tokens=1024, messages=messages, tools=tools
    )
    messages.append({"role": "assistant", "content": response.content})
    if response.stop_reason == "end_turn":
        break
    for block in response.content:
        if block.type == "tool_use":
            result = execute_tool(block.name, block.input)
            messages.append({"role": "user", "content": [
                {"type": "tool_result", "tool_use_id": block.id, "content": result}
            ]})
```

Here `messages` starts with the user's task, and `tools` and `execute_tool` are yours. This pattern is the hand-written Messages API agent loop.